At a small bakery chain, Noor is the one developer, and she is connecting Claude on Google Cloud's Vertex AI to a Python function that counts the loaves left in a shop. The function returns a plain number such as 42, and she is unsure where that value goes and in what form.

It belongs in the `content` field of a tool result block, the structure that carries a function's output back to Claude during tool use. That field holds the output of the tool function converted to a string. A current-time tool, for example, would send "12:47:13". Since Noor's function produces a number, she converts it first:

```python
{
    "type": "tool_result",
    "tool_use_id": response.content[1].id,
    "content": str(result),
    "is_error": False
}
```

Here `result` is what her function returned, and `response.content[1]` is the tool use block in which Claude asked for the call.